**Q: No Fable or Mythos in our stack, just Opus, Sonnet and Haiku. Which exact IDs are on the supported list for collecting Claude batch refusals and resending them?**

Six IDs across those three families are listed for Anthropic's pattern of retrying refused batch requests. Claude Opus has three: `claude-opus-5`, `claude-opus-5-5` and `claude-opus-5-6`. Claude Sonnet has two: `claude-sonnet-5-5` and `claude-sonnet-5-6`. Claude Haiku has one: `claude-haiku-5-5`.

In this pattern, you read the results of an ended Claude Message Batch, select those marked `succeeded` with the stop reason `refusal`, and submit them to another model. Anthropic's Python example sends its retries to `claude-opus-4-8`.